**Why a very long name was rejected or ignored**

In Claude Code 2.1.292 (October 6, 2026), going past 256 characters began to have two possible results. For a skill's `name` or a plugin file's `name`, the value is ignored. For an agent, the name is rejected. A name of exactly 256 characters is within bounds, since that figure was set as the maximum length for agent names.